`none` became an accepted option for `tool_choice` in Claude's Messages API on February 27, 2025. The `tool_choice` parameter relates to Claude's use of tools in a request, and the new `none` option prevented Claude from calling any tools at all. Anthropic introduced it on the same day as URL source blocks and the OpenAI-compatible endpoint.